**Format of `requestState` in MCP SEP-2322**

`requestState` is an opaque string that is meaningful only to the server. Model Context Protocol proposal SEP-2322 (created 2026-02-03, Final) leaves the encoding open: plain JSON, base64-encoded JSON, an encrypted JWT and serialized binary are given as examples. A server includes the field in an incomplete response, and the client returns it on the retry:

```json
"requestState": "eyJyZXNvbHV0aW9uIjoiRHVwbGljYXRlIn0..."
```

No choice of format removes the validation duty. Whenever a request contains `requestState`, the server MUST validate it.